A prompt can measure roughly 30 percent more tokens on one Claude model than on another without a word being changed. Text that came to 10,000 tokens on a model earlier than Claude 4.7 would come to about 13,000 on a Claude 4.7 or later model. The cause is the newer tokenizer used by Claude 4.7 and later models and by Claude Mythos Preview, whose ID is `claude-mythos-preview`.